**Pipeline setup: three ways past a blocking scan, ranked**

During the setup of a Plugins API release pipeline, take the first case that fits when a content scan blocks the version you want served:

1. Another stored version has the content you want. Repeat the step **Check the scan of the version you want served** for it.
2. The plugin is not pinned, and the scan does not withhold its served version. Complete the setup with that version, then upload the new one through the steps for each new build.
3. Neither applies. Upload a new version and repeat the scan check for it.